From 71% to 92% is the change in eval score that Anthropic's workshop materials report after an inventory agent was decomposed. Any single run can land away from those figures, because LLM variance is given as ±8 points per run, and the ranges are recorded in the file `evals/reference_scores.json`. The measurement comes from the StockPilot workshop, found in the `agent-decomposition/` folder of anthropics/cwc-workshops.